When a user wants to see their datasets, look at one, check its status, review its quality evaluation or obtain export links, Claude has a tool for each: `list_datasets`, `get_dataset`, `get_dataset_status`, `get_dataset_evaluation` and `get_dataset_export_links`. These inspection tools ship with Adaption, the Claude marketplace plugin for managing datasets and fine-tuning.